# Interview Question with a Model Answer: Spot the Three Faults

**Prompt.** An agent on Claude Managed Agents (beta, Amazon Bedrock) uses an MCP toolset backed by an AgentCore Gateway. The gateway's `tickets` target offers `search_tickets`, `close_ticket` and `delete_ticket`. Today the toolset's per-tool `configs` (C#, Go: `Configs`) hold an `always_allow` entry for `tickets___close_ticket` and an entry disabling `tickets___delete_ticket`. A colleague wants every call approved and search turned off, and proposes an update that:

- sets `default_config.permission_policy` to `{"type": "always_ask"}`
- sends the close entry back exactly as read
- omits the delete entry
- adds an entry named `tickets_search_tickets` to disable search

What is wrong?

**Model answer.**

*First, the close entry.* An entry's policy overrides its toolset's, and an entry that is read and sent back keeps its policy. Changing only the default (Java, PHP: `defaultConfig.permissionPolicy`; C#, Go: `DefaultConfig.PermissionPolicy`) leaves closing on `always_allow`. That entry needs `{"type": "always_ask"}` too.

*Second, the omission.* The update replaces the agent's `tools` (C#, Go: `Tools`). With the disabling entry gone, the delete tool can become enabled. Everything to be kept must be in the request.

*Third, the name.* The gateway names tools `<target>___<tool>` with three underscores, where the target is what sits behind the gateway, for example an AWS Lambda function or your own MCP server. The search tool is `tickets___search_tickets`. An MCP entry applies only with the exact name, and a mismatch raises no error, so search can stay enabled. Take the name from the gateway's tool list.